**Q: My Claude Code status line script chokes right after I run `/compact`. I already handle the start of a session. What else am I missing?**

The `context_window.current_usage` object, which holds per-category token counts, has two empty periods. It is `null` until the conversation has an API response, which is the startup case you covered. After `/compact`, it is either `null` or filled with zeros until the next API call. A null check alone misses the all-zeros form, so have your script treat both forms as "no data yet." A `jq` fallback turns the null form into zero, leaving one condition to test:

```bash
IN=$(echo "$input" | jq -r '.context_window.current_usage.input_tokens // 0')
```

Here `$input` is the JSON read from stdin with `input=$(cat)`.